**Inspecting a session resource from the terminal**

To look at one resource of a Managed Agents session from a shell, a developer with an Anthropic API key, a session ID and a resource ID can run a single command with three headers:

```bash
curl https://api.anthropic.com/v1/sessions/$SESSION_ID/resources/$RESOURCE_ID \
    -H 'anthropic-version: 2026-10-21' \
    -H 'anthropic-beta: managed-agents-2026-04-01' \
    -H "Authorization: Bearer $ANTHROPIC_API_KEY"
```

The headers supply the version, the beta value and the credential. This GET request reaches the Claude API's beta endpoint named Get Session Resource.